**Release notes, client updates and bulk edits**

Updating a hundred records at once is one job a team can hand to Claude when its work lives in Fibery. Others include converting meeting notes into assigned tasks, producing a client update based on open tasks, and drafting the month's release notes from what shipped. Fibery lists these uses under the heading "Put your data to work" in its description of the Fibery plugin on the Claude marketplace.